Small nonprofits lose hours clicking through foundation websites for grant deadlines, and many of those pages fill in their content with JavaScript. A developer wants Claude to do the clicking in a browser the product already runs, and asks what the first request looks like.

The browser use tool fits, since the work stays inside webpages and involves acting on them. Two things begin the loop: a `browser_toolset_20260801` entry in `tools`, with no `name`, and a user prompt that calls for web work. Other tools may sit in the same array. In the Python SDK:

```python
client = anthropic.Anthropic()
response = client.messages.create(
    model="claude-opus-5-6",
    max_tokens=2048,
    tools=[{"type": "browser_toolset_20260801"}],
    messages=[{
        "role": "user",
        "content": "Open example.com/grants and list the upcoming deadlines.",
    }],
)
```

The application then executes the browser calls Claude returns. Everything those pages supply counts as untrusted input.